**Q: I only wrote the callbacks I care about in my Zoom Video SDK app on Linux, and now I'm getting "pure virtual method called". What's going on, and do I really have to write the rest?**

You do have to write them, though they can be empty. The Zoom plugin, a partner-built Claude plugin in Anthropic's knowledge-work-plugins repository, attributes "pure virtual method called" to missing method implementations of `IZoomVideoSDKDelegate`, the SDK's delegate interface. Its "Common Build Errors" page for the Video SDK on Linux places the message among the compiler errors and gives this solution: "Implement ALL delegate methods (even empty stubs)." Every `IZoomVideoSDKDelegate` method therefore needs an implementation, and a stub with an empty body is acceptable for a method your application doesn't use.